**Does the self-hosted Agent Proxy pick up config changes on the fly, or will changing something disturb people who are working?**

Changes are not applied live. The proxy reads its settings from environment variables when it starts, so changing one takes two steps: edit the variable, then restart the proxy. Whether anyone is disturbed depends on how long the proxy is unavailable. If it stays down for longer than a runner's lease, that runner can exit, and the sessions on it are interrupted. A missing or invalid setting stops the proxy from starting, so check the new value before you restart.